Using a person's git email as a client's identity is refused as of Claude Code 2.1.334. The refusal comes from a check that this release also extended to sessions running on an API key, Bedrock or Google Cloud's Agent Platform. A user who does not want it running turns it off by disabling the Privacy plugin. Anthropic's changelog names it the account email check.